**When Anthropic said in August 2026 that its Cyber Verification Program was about to change, did teams like mine need to hold off on applying? And a friend's company was already accepted. Were they supposed to do something?**

There was no reason to wait. On August 21, 2026, with the expansion still pending, Anthropic encouraged all security teams performing legitimate cybersecurity work to apply to the Cyber Verification Program, which gives accepted organizations reduced safeguards on Claude Opus and Sonnet models. Your friend's company had nothing to do either. For organizations already enrolled and accepted, Anthropic said "no action is needed" and that it would reach out to them with updates.